**Porting Claude Tag code between Java, PHP, C# and Go**

Moving Claude Tag API code from the Java SDK to the PHP SDK changes one letter in the Slack ID filters: `slackWorkspaceId` and `slackChannelId` become `slackWorkspaceID` and `slackChannelID`. Those two languages agree on `includeInherited` and `updatedAt`. C# and Go capitalize the first letter throughout, giving `SlackWorkspaceID`, `SlackChannelID`, `IncludeInherited` and `UpdatedAt`. Each spelling maps to a snake_case name in the API, a beta for Claude Enterprise organizations: `slack_workspace_id`, `slack_channel_id`, `include_inherited` and `updated_at`.